Morning snow reports from a ski resort's agent never reach the staff Slack channel. The developer stored a Slack incoming-webhook address in a Claude Managed Agents vault, the store that swaps a sandbox placeholder for the real secret as a request goes out, and had the agent post to it.

That address cannot be vaulted. A Slack incoming-webhook URL carries its secret in the URL path, and vault substitution covers request headers and body only, never the path. The same holds for any endpoint with a secret in its path.

Header-based auth is the fix. For Slack, the agent calls `chat.postMessage` with a bot token in the `Authorization` header. The developer saves the bot token as an `environment_variable` credential, includes Slack's API host in its allowed hosts, and the placeholder in the header is replaced at egress. Self-hosted sandboxes do not yet support that credential type.